**Finding the field list for Claude Platform telemetry destinations**

*I'm writing typed structs for telemetry destination requests and want the authoritative list of fields. I browsed the OpenTelemetry pages under manage-claude, but where's the actual API reference?*

It sits in a different branch of the docs. The telemetry destinations API reference for Claude Platform is filed under the beta organization section of the API docs:

```bash
curl https://platform.claude.com/docs/en/api/beta/organization/telemetry_destinations.md
```

That page describes every request field, along with the response fields, `state` and `delivery_health` among them, so it is the right basis for your structs. Notice the `beta` segment in the path: this reference is grouped with the beta organization APIs.